**In what order do things happen when a spreadsheet export has to reach an agent's sandbox in Claude Managed Agents?**

Upload first, then mount. Claude Managed Agents (beta) takes files in two steps. Step one sends the file to the Files API, which returns an object with an `id`. Step two passes that ID as the `file_id` of a session resource, which mounts the file in the sandbox so the agent can read and process it. In Python, with `agent` and `environment` already created:

```python
file = client.files.upload(file=Path("data.csv"))

session = client.beta.sessions.create(
    agent=agent.id,
    environment_id=environment.id,
    resources=[{"type": "file", "file_id": file.id}],
)
```

Amazon Bedrock works differently: sessions there get their files without the Files API, so this upload step doesn't describe that platform.